**Is the text on the light Claude button pure black? I'm eyeballing it from a screenshot.**

Close, but no: it's `#141413`. The light version of the Claude button, used for sign-in and Linked billing in Claude Platform OAuth, has these five colors:

| Part | Light button |
| --- | --- |
| Background | `#FFFFFF` |
| Text | `#141413` |
| Border | `#87867F` |
| Background on hover | `#F5F4ED` |
| Logo | `#D97757` |

The light button is what the `claude-button` class gives you on its own. Use the values exactly, since the colors aren't among the things you may change. Claude Platform OAuth is a Beta Service, so it can change during the beta and might not be suitable for production use.